**Extra JSON keys on `validate_repository`**

*I'm sending `{"repository_url": ..., "branch": "main"}` and getting 400. The URL opens fine in a browser.*

`branch` is the problem. This Claude Enterprise Plugins API endpoint takes a JSON object with only `repository_url` and `ref`, and any other field, or a body that isn't a JSON object, returns `400`. Send this instead:

```json
{"repository_url": "https://github.com/example-org/claude-plugins", "ref": "main"}
```

Moving the branch into the URL fails too, because a longer path such as `/tree/main` is refused. The URL must have the form `https://github.com/{owner}/{repo}`, with an optional `.git` suffix. You also get `400` when it is missing, is longer than 2,048 characters, carries credentials, points at another host, or uses a port other than 443 or 80.